**Moving off a deprecated organization field**

Code that groups Claude Compliance API chats or projects by their `org_`-prefixed `organization_id` depends on a field that is deprecated on those two record types. The prefixed field, also present on Activity Feed records, points to the right organization, but its form differs from the `uuid` that List organizations returns. A different field matches that `uuid` exactly and exists on Activity Feed, chat, project, and session records alike, so it serves as the join key: `organization_uuid`.